Audience, venue, and approximate length are the details worth stating when asking Claude for an animation. "Turn this quarterly report into a 30-second explainer for our all-hands" names the setting and the duration, and attaching the report lets Claude work from the real material. Data and images can be attached for the same purpose. These habits improve the output of Claude Motion, the beta animation feature for Team and Enterprise plans.